**One connector for a crowded quarter in people operations**

Dawit, a chief of staff, has a long list: answer leadership's questions about the workforce, sketch a new team structure, review employment contracts, and cut down on repetitive HR chores. His company runs its global employment through Remote, and he wants to know whether an AI tool connected to it could help.

Remote's listing in the Claude marketplace on claude.com names five uses for its Remote MCP connector, which links AI tools to Remote's employment infrastructure. It says users can query workforce data in natural language, meaning ordinary questions in plain words; build compliance dashboards; plan reorgs, or reorganizations; audit contracts; and automate HR workflows. Four of these line up with Dawit's list, and the dashboards are an extra option. These uses are Remote's description of the connector. He can add it through the listing's "Add to Claude" option.